**Spoken audio counts as a prompt**

Audio that a user speaks to Claude is effectively a prompt, and transcribing it involves streaming it to Anthropic. When Claude for M365 connects through a third-party platform like Microsoft Foundry or Amazon Bedrock, prompts do not go from the add-in to Anthropic directly. For that reason, organizations on third-party authentication are not offered dictation in Claude for M365, which is available only with direct Claude authentication in desktop Office applications.